**An allowance based on the average run**

For a Claude API agent that assembles construction bid packages, a developer averaged last month's token use, planned to give the model that figure as its allowance, and wrote logic to raise it whenever a job ran long.

Both parts should change. For a task budget, the token allowance that the model sees and paces itself against, the recommended starting point is the 99th percentile of per-task token spend measured with no budget in place. The developer computes that from unbudgeted runs, then tests higher or lower values on an eval.

The adjustment logic should go too. A task budget is set once, on the first request of the task, because changing it mid-task invalidates the prompt cache. Task budgets are in beta and not available on every current model, so the developer should confirm support for the agent's model first.